Cheaper requests with less reasoning on Claude Opus 5.5 cannot be had by turning thinking off. The model always uses adaptive thinking, and a Messages API request containing `thinking: {"type": "disabled"}` fails with a 400 error whether effort is `low`, `medium`, `high`, `xhigh` or `max`. What a developer can adjust is the number of tokens the model spends, and the primary control for that on Claude Opus 5.5 is the effort parameter, `output_config.effort`.